`session.thread_created` usually opens an advisor consultation in Claude Managed Agents (beta), where the primary thread seeks guidance from another model. The typical sequence is:

1. `session.thread_created`
2. `session.thread_status_running`
3. `agent.thread_message_received`, which holds the advice
4. `session.thread_status_idle` with `stop_reason: end_turn`
5. `session.thread_status_terminated`

This order is typical, not guaranteed: the advice may be delivered after the idle or terminated event, so neither one proves the advice has arrived.